Old reasoning can pile up in a long agent session on Claude Opus 4.5 or Claude Haiku 5.5. These models, among others on the Claude API, keep previous thinking blocks by default, so the thinking behind a finished tool call remains in context when the user sends the next message, and it counts toward the context window like other input tokens. It is no longer required once the tool use cycle is complete. A developer who wants it gone uses thinking block clearing, a context editing strategy for thinking blocks from earlier turns.